Invalid JSON in `~/.claude.json` stops Claude Code from starting, and launching again does not help, because Claude Code does not modify the file and a person has to repair it first. An application on TypeScript Agent SDK v0.3.318 or later with Claude Code v2.1.318 or later can detect this case from the result's `startup_failure_reason` field, which holds the value `config_file_invalid`.